**Q: I'm new to administering Claude Desktop. A user sent me a policy message from a Code session, and where I expected a server name it shows something starting with `wsl:`. They aren't connected to any remote machine. What am I looking at?**

That is the policy status message for a Code session in WSL. Claude Desktop 18.19841.0 or later reuses the message that it shows for a remote host in sessions over SSH, and puts `wsl:<distribution>` where the host would go. The part after the colon identifies the WSL distribution.

The message appears when Claude Code in WSL answered that it doesn't apply your Claude Desktop policy values and a limit from that policy is missing. The session continues after showing it.